A small team running a tutoring marketplace wants each school to pay for the Claude usage of its own teachers. The lead developer has sketched an approval flow in which a school administrator connects an account, and she plans to launch it the week before term starts, then leave the code untouched for a year.

Claude Platform OAuth covers that kind of connection, but her schedule needs to account for its status. It is a Beta Service, which means prerelease software provided under her agreement with Anthropic, such as the Commercial Terms of Service, and the Service Specific Terms. Endpoints, parameters and behavior can all change while the beta lasts, so an integration written today may need revisiting. The service also might not be suitable for production use, which she has to weigh before tying a fixed launch date to it.